Refusals occasionally reach users of a screenwriting assistant even though its developer turned on automatic backup models. It happens in sessions where a long script continuity check runs in the background. The request contains this setting:

```
fallbacks: "default"
```

The background check is an async tool call on the Claude Messages API, and that affects server-side fallback. When a request has the wait tool, a running result (a call still in progress), or a late result (one sent after a call's first result), the API skips the fallback models that don't support async tools. If skipping them leaves no fallback model for the refusal's category, the refusal stands, so the app still needs code that handles a refusal.

An explicit list behaves differently: a model listed in `fallbacks` that lacks async tool support makes the request return a 400 error.